# Questions and Answers on Limits of the Confluence Cloud REST API

The answers below reflect the endpoint reference in the confluence-api skill of Anthropic's claude-tag-plugins repository.

**Can the API attach a comment to a newly highlighted passage?**
The reference says it can't anchor a new selection. Inline comments, the type tied to highlighted text, are created from the editor, and the API can read them and reply to them. The other type, footer comments, forms the page-level thread at the bottom.

**What does a write to the inline comments endpoint contain?**
`/api/v2/inline-comments` accepts `GET` and `POST`. The `POST` body includes `inlineCommentProperties`, with the fields `textSelection`, `textSelectionMatchCount` and `textSelectionMatchIndex`.

**How are the open inline comments on a page listed?**
The page-level listing takes `resolution-status`, which may be `open`, `resolved` or `dangling`:

```
GET /api/v2/pages/{id}/inline-comments?resolution-status=open
```

**Is the download link in attachment metadata a complete URL?**
It is not. `GET /api/v2/attachments/{id}` returns `downloadLink` / `_links.download` relative to the site's `/wiki` root, so `${CONFLUENCE_BASE}`, the variable holding that root, has to be prepended. The reference calls these ad-hoc `/download/attachments/...` URLs deprecated.

**What can v2 do with attachments besides returning metadata?**
`GET /api/v2/attachments` lists all attachments visible to the caller, with `mediaType`, `filename` and `status` among its parameters. `DELETE /api/v2/attachments/{id}` moves an attachment to trash and has a `purge` parameter.

**Will Confluence compute the difference between two versions?**
No diff endpoint exists, according to the reference. A client that needs a comparison fetches both versions and diffs their bodies itself.